**There's no user name to click in the Claude Console, so how am I supposed to unlink one specific person there?**

You go by connection ID. For an app using signing in with Claude (a Beta Service), open the app from the OAuth apps page with the Admin role, then:

1. On **User events**, find the person's `sub` and copy their most recent **Connection ID**.
2. Switch to **Overview** and locate the row with that ID.
3. Open the row's menu, select **Unlink** and confirm.

Check the ID before confirming, since an unlink can't be reversed. **User events** reaches back only 28 days, so the ID may not be there. When you can't find it, ask the user to unlink your app on claude.ai.